**Q: Our team wiki says Opus 4.7 on Vertex only gets 200K of context in Claude Code unless you add `[1m]` to the model ID. Is that still true?**

That note describes Claude Code versions before v2.1.287. In those versions, the Fable models and Opus 4.7 and later ran with a 200K context window by default on Google Cloud's Agent Platform (formerly Vertex AI), and they reached the 1M token window through a `[1m]` suffix.

From v2.1.287, the Fable models and Opus 4.7 and later run with the 1M window by default on Agent Platform, so the suffix isn't needed. Opus 4.6 and Sonnet 4.6 still reach 1M only through their `[1m]` variant.